**Change request declined: trimming the EFS storage roles**

*Context.* Our Amazon S3 bucket is customer-owned storage for Enterprise Frontier Safeguards (EFS), which is in beta and stores Sealed Safety Data in our AWS account. We applied the Terraform file from the Claude Console. That one apply produced the bucket, the KMS key, and all seven IAM roles, as the CloudFormation stack would have. Only teams using their own tooling build the roles separately.

*Request.* After a permissions cleanup, an engineer proposed two edits:

1. Drop `kms:DescribeKey` from the `verify` role, since no other role has it.
2. Drop `kms:Decrypt` from the `transcripts` role, since it isn't meant to read Transcripts.

*Findings.* Both permissions are part of the intended setup. The `verify` role holds `kms:GenerateDataKey`, `kms:Decrypt`, and `kms:DescribeKey`, and it alone has the third. Its object work stays under `verify/`, where it writes, reads, and deletes test objects and their versions and lists versions. Elsewhere it reads the bucket's configuration, lists `inventory/`, and reads inventory report manifests.

The `transcripts` role comes with `kms:GenerateDataKey` and `kms:Decrypt`. It writes under `transcripts/` and can list and permanently delete Transcript versions. It already can't read a Transcript, so the second edit isn't needed to get that result.

*Decision.* Declined. Once the bucket and roles exist, four things stay as created: the bucket, its bucket policy, its KMS key's policy, and the roles. Setting `ReviewExpiryDays` is the sole exception. If Anthropic's checks find either proposed edit, they fail.